`workflow_run.error` does not mark the end of a dynamic workflow run in Claude Managed Agents (beta), so the loop that follows runs has no branch that removes a run on it. The run's ID stays in the client's set of open runs until `workflow_run.status_ended` arrives. That later event also reports how the run ended, in `event.result.type`. In Python:

```python
case "workflow_run.status_ended":
    open_runs.discard(event.workflow_run_id)
    print(f"Run {event.workflow_run_id} ended: {event.result.type}")
```